Tomás wrapped his company's travel-planning agent as a single tool on a Model Context Protocol (MCP) server. It works, but he had to invent his own rules for keeping long jobs alive, for telling clients what the agent can do, for handing work to another agent, and for carrying a conversation across several turns.

His experience is the one that the charter of the MCP Agents Interest Group describes. According to the charter, agent-backed systems are today typically exposed in one of two ways: as ordinary tools, or through framework-specific integrations. That leaves four things to ad hoc conventions: durable execution, capability discovery, delegation, and multi-turn interaction. Tomás's home-made rules cover exactly those four. The Agents Interest Group evaluates which remaining gaps require protocol support, so it is the MCP community group where his workarounds are a relevant use case.